**Zero hits should still produce an answer**

A user asks about a product the knowledge base does not cover, and the application's search tool comes up empty. If the tool describes that outcome in words, a model such as `claude-opus-5-6` can tell the user that nothing matched, and the chat continues. So for tools that feed `search_result` blocks to the Claude Messages API, the graceful path for failures and empty searches is a plain text block, not a raised error. A Python tool handler might do this:

```python
if not hits:
    content = [{"type": "text", "text": "No results found."}]
else:
    content = hits  # search_result blocks only
```